**`the server offers no sign-in form this sender can use`**

A self-hosted Claude Managed Agents server logs this message when the mail server offers none of the sign-in methods that the risk detection email sender can use. The `check-mail` command shows it too. The change is made on the mail server: turn on `PLAIN` or `LOGIN` sign-in there. As with other settings errors, restart the Managed Agents server after the fix.